**Using `agent_id` correctly**

`agent_id` is the claim that, paired with `iss`, tells an authorization server which agent a workload authorization grant comes from. Such grants are JWTs that a self-hosted Claude Managed Agents deployment signs and trades for access tokens. The pair has to match an agent that the deployment's operator listed for that authorization server. Two substitutes are ruled out: `sub`, because its value can change, and any claim that agents share.